**Hand-rolling a tool loop with thinking enabled. How does Claude link my result to its call, and where does the thinking go?**

The link is the ID: `tool_use_id` in your `tool_result` block must match the `id` of Claude's `tool_use` block. The thinking stays in the assistant message, which you resend whole between the user's question and your result.

```json
{
  "messages": [
    { "role": "user", "content": "What's the weather in Paris?" },
    { "role": "assistant", "content": [
      { "type": "thinking", "thinking": "", "signature": "EqMBCkYICxIM..." },
      { "type": "tool_use", "id": "toolu_01CswdEQBMshySk6Y9DFKrfq",
        "name": "get_weather", "input": { "location": "Paris" } }
    ] },
    { "role": "user", "content": [
      { "type": "tool_result", "tool_use_id": "toolu_01CswdEQBMshySk6Y9DFKrfq",
        "content": "20°C, sunny" }
    ] }
  ]
}
```

In this Claude API example the `thinking` text is empty, and the block still goes back with its `signature`. If you'd rather not manage this yourself, the tool runner sends the blocks back for you.